`/v1/sessions/{session_id}/events` is guarded by two different IAM permissions on Claude Models on Google Cloud (Anthropic managed), depending on the HTTP method. A `GET` request reads the session's events and is authorized by `sessions.get`, found in `roles/claude.viewer`, `roles/claude.user` and `roles/claude.admin` alike. A `POST` request sends events to the session and is authorized by `sessions.update`. That write permission ships with `roles/claude.user` and `roles/claude.admin` but is missing from the Viewer role.